`tunnel-client` is the Docker Compose service that you recreate after storing a new connect token for a Claude Enterprise MCP tunnel. Run both commands in the install's deployment directory:

```bash
docker compose up -d --force-recreate --no-deps tunnel-client
docker compose logs tunnel-client
```

The log should show `relay authenticated` and no `at capacity` line. If it doesn't, look up the cause among the tunnel client errors.